A support team lead, Aisha, asks Claude in Slack to summarize a week of bug reports. It stops partway and posts a short apology that names no cause:

> Something went wrong and I couldn't finish this turn. Mention me to retry.

Aisha looks for a hidden meaning in the wording, but there isn't a single one. In Claude Tag, which is Claude working in Slack threads, this message is the catch-all for a turn that stopped mid-task. The error matched none of the more specific messages, such as those about API rate limits or usage credits, so the cause varies. She should mention `@Claude` in the same thread to retry, and Claude picks up where it stopped. If the message repeats on every retry, the next step is to [give feedback](https://support.claude.com) from the thread where it happened.